Ratehub Mortgage is a plugin listed in the Claude marketplace at claude.com/marketplace/plugins/ratehub-mortgage. Its listing sums up its job in one line: "Find and compare Canada's best mortgage rates." The page carries an "Add to Claude" button, which is how a user adds the plugin to Claude. Ratehub says on the listing that it makes it easy to compare the best Canadian mortgage rates in seconds.